A dropdown menu is holding up an internal export tool at a wind farm operator. The developer's draft has one option, "conversations", and a colleague points out that reviewers will also ask who was using Claude and which documents and projects were involved.

For a Claude Enterprise organization, the Compliance API supplies the list. It lets the organization call Anthropic's API after the fact and retrieve six kinds of data for audit and export:

- activity
- chats
- files
- projects
- session transcripts
- users

The menu can therefore carry six entries, with chats and session transcripts listed separately because they are separate kinds. Every entry describes something that has already occurred. Should the operator later want to stop a request before it reaches the model, the export tool is the wrong place; that is the job of Inference hooks, which return allow or deny verdicts before inference runs.